An intern on an operations team copies a request address containing square brackets into her terminal and asks whether she can run it as written. She is calling the Datadog REST API with curl, and the brackets need special handling.

Many Datadog query parameters have bracketed names, such as `page[size]` and `filter[query]`. According to the datadog-api skill in Anthropic's claude-tag-plugins repository, such parameters require either `curl -g` or percent-encoding. The skill's `ddog` helper handles this with its `-g`, so requests made through the helper are covered. When she runs curl herself, she adds `-g` or percent-encodes the brackets. One example is `GET /api/v2/metrics`, whose parameters include `filter[configured]` and `window[seconds]`. The skill's `SKILL.md` describes the requirement under Request setup.